Reading organization-wide activity events for a Claude Console organization takes two steps in a fixed sequence: enable the Compliance API, then create a Console Admin API key. Enabling the API later doesn't help a key that already exists, and the fix is to create a new key in its place. Switching to an `org:admin` token is no workaround, because tokens can't read these events. They are served by the Compliance API's Activity Feed.